Joaquín's activity log for a real estate startup shows an agent calling its built-in tools, but some of the outcomes are missing from the screen. His filter looks for a single event type.

Anthropic's beta API returns a session's events through two endpoints. List Events lists them, and Stream Events streams them:

```http
GET /anthropic/v1/sessions/{session_id}/events
GET /anthropic/v1/sessions/{session_id}/events/stream
```

With either one, the result of a built-in tool call can be a `user.tool_result` event or an `agent.tool_result` event. A filter that matches only `agent.tool_result` drops every result that arrives as `user.tool_result`, and the reverse is also true. Joaquín fixes the gaps by handling both types, in the code that loads the list as well as in the code that reads the stream.